"Append-only" is the rule for conversation history on Claude Haiku 5.5: add new turns at the end and leave what was already sent alone. The rule protects thinking blocks, the content blocks in which the model returns its reasoning. A Claude Haiku 5.5 thinking block remains valid only as long as three things sent ahead of it stay the same:

- the `system` prompt
- the `tools`
- every earlier message

Messages API code that sends thinking blocks back should therefore treat these three parts as fixed for the rest of the conversation.